**Which argument comes first when working with skill versions in TypeScript**

Fetching or removing one specific skill version starts from the version itself, not the skill ID: those calls return a `SkillVersion` and a `DeletedSkillVersion` respectively. Adding a version or listing a skill's versions starts from the skill ID, returning a `SkillVersion` or a `SkillVersionsPageCursor`. In Anthropic's TypeScript SDK these are `retrieve`, `delete`, `create` and `list` under `client.skills.versions`.

```ts
// GET and DELETE /v1/skills/{skill_id}/versions/{version}
client.skills.versions.retrieve(version, { ...params })
client.skills.versions.delete(version, { ...params })
// POST and GET /v1/skills/{skill_id}/versions
client.skills.versions.create(skillID, { ...params })
client.skills.versions.list(skillID, { ...params })
```